A museum's audio-guide app lets Claude fetch exhibit notes through a tool on the Claude API. A tool is a function that the app defines and Claude asks to call, supplying its input as JSON. The developer routes each call by checking whether the serialized input text contains `"Musée"` or a gallery path such as `"paintings/room4"`. After the team switches to a newer Claude model, those checks stop matching.

The cause is JSON escaping. Claude model versions differ in how they escape Unicode characters and forward slashes, so string comparison on tool inputs can fail with newer models. An accented letter or a slash may be written differently in the raw text.

The fix is to stop comparing serialized strings. Parse the input with `json.loads()` in Python or `JSON.parse()` in JavaScript, and then compare the decoded values. Never match against the raw serialized input.